A developer building a long-running tabletop game narrator in C# switches to the Claude API's beta endpoint. She assumes every type simply gains `Beta` at the front, types `BetaMessageCreateParams`, and can't find it.

In the Anthropic C# SDK (version 13.1.0), the prefix inside the `Anthropic.Models.Beta.Messages` namespace is inconsistent. These types keep their plain names there: `MessageCreateParams`, `MessageCountTokensParams`, `Speed`, `Display`, `Effort`, and helper unions such as `Tool` and `ContentBlock`. The `using` line is what makes them the beta versions. Message types such as `BetaUserMessageParam` and `BetaMessage` do carry the prefix, so both naming styles appear in one request:

```csharp
using Anthropic.Models.Beta.Messages;

var betaParams = new MessageCreateParams   // beta type, no prefix
{
    Model = "claude-opus-5-6",
    MaxTokens = 16000,
    Messages = messages,
};
BetaMessage resp = await client.Beta.Messages.Create(betaParams);
```